**Q: The `requestState` my MCP client receives looks like base64 JSON. Can I decode it to show progress, or send an empty one when the server omits it?**

Neither is allowed. MCP proposal SEP-2322 (Multi Round-Trip Requests, created 2026-02-03) says a client that gets `requestState` in an `InputRequiredResult`, the server's incomplete response, MUST echo the exact value when retrying the original request. It MUST NOT inspect, parse, modify or assume anything about the contents. If the server sent `"foo"`, the retry's `params` include:

```json
"requestState": "foo"
```

When the result has no `requestState`, the client MUST NOT include one in the retry. The SEP is a Final, historical record, so the current MCP specification takes precedence on any later change.